Amara maintains a Model Context Protocol (MCP) server that lets Claude read her lab's microscope images. Each tool currently compares paths against its own hard-coded folder name, and the copies have drifted apart. She wants a single yes-or-no test for file access.

MCP roots supply the list to test against. Roots are the files and folders on the local machine that the server has been granted access to. Because the MCP SDK does not enforce root restrictions automatically, the typical pattern is a helper function like `is_path_allowed()` that does four things:

- It takes a requested file path.
- It gets the list of approved roots.
- It checks whether the requested path falls within one of those roots.
- It returns true or false for access permission.

Amara can replace the scattered comparisons with calls to this helper before each file operation.